A file-organizing assistant on the Claude API has tests that compare each tool input, as serialized JSON text, against a saved string. After the team moves to a newer Claude model, the tests that involve paths such as `photos/café` start to fail, although the paths look correct.

Escaping is the cause to check. Unicode and forward-slash escaping in serialized tool inputs differs between Claude model versions, so a string comparison on those inputs can fail with newer models. Escaping is the way JSON text writes certain characters, and two different strings can decode to the same value. In Python:

```python
import json

a = '{"path": "photos/café"}'
b = '{"path": "photos\\/caf\\u00e9"}'

print(a == b)                          # False
print(json.loads(a) == json.loads(b))  # True
```

The team changes its tests to parse with `json.loads()` and compare the resulting values.